# How to shorten stored Voyage AI vectors in Python

Suppose a coding assistant built on Claude searches a repository using `voyage-code-4`, Voyage AI's model for code retrieval and agentic coding. (Its domain-specific siblings are `voyage-law-2` for legal work and `voyage-finance-2` for finance.) The index holds vectors of 1024 dimensions, the model's default, and you want 256.

Re-embedding is unnecessary. Voyage AI models that support multiple output dimensions, `voyage-code-4` among them, produce Matryoshka embeddings, in which one vector contains representations running from coarse to fine.

1. Keep the leading dimensions of each vector, here the first 256.
2. Check that no truncated row has a norm of zero, which would cause division by zero.
3. Divide each row by its Euclidean norm to restore unit length.

```python
import numpy as np
import voyageai


def embd_normalize(v: np.ndarray) -> np.ndarray:
    row_norms = np.linalg.norm(v, axis=1, keepdims=True)
    if np.any(row_norms == 0):
        raise ValueError("Cannot normalize rows with a norm of zero.")
    return v / row_norms


vo = voyageai.Client()

# Stands in for vectors already stored at 1024 dimensions
embd = vo.embed(
    ["Sample text 1", "Sample text 2"],
    model="voyage-code-4",
    input_type="document",
).embeddings

resized_embd = embd_normalize(np.array(embd)[:, :256]).tolist()
```

Step 3 matters for scoring. Voyage AI embeddings are normalized to length 1, and that property makes the faster dot product equivalent to cosine similarity. It also makes cosine similarity and Euclidean distance rank results identically. Normalizing after truncation brings the shortened vectors back to that length, so any of the three measures can be chosen on the same terms as before.

For text that has not been embedded yet, skip the slicing and pass `output_dimension=256` to receive shorter vectors directly from the API.